**Compatibility matrix: Claude effort defaults and upper levels by model**

Effort controls how many tokens a Claude model spends on a response. Two questions decide whether a Messages API setting is portable: what the model does when no level is given, and whether it accepts the two top levels.

- **`xhigh`** extends capability for long-horizon work: agentic and coding tasks lasting over 30 minutes, with token budgets in the millions.
- **`max`** removes every constraint on token spending apart from the output token limit. It is meant for tasks that need the deepest possible reasoning and the most thorough analysis.

| Models | `xhigh` | `max` |
| --- | --- | --- |
| Claude 4.7 and later models | Yes | Yes |
| Claude Mythos Preview, Claude Opus 4.6, Claude Sonnet 4.6 | No | Yes |
| Claude Opus 4.5 (`claude-opus-4-5-20251101`) | No | No |

**Messages API defaults**

| Default | Models |
| --- | --- |
| `medium` | Claude Opus 5.6, Claude Opus 5.5, Claude Sonnet 5.6, Claude Haiku 5.5 |
| `high` | Every other model that supports effort |

**Model IDs that accept the effort parameter**

- Opus: `claude-opus-5-6`, `claude-opus-5-5`, `claude-opus-5`, `claude-opus-4-8`, `claude-opus-4-7`, `claude-opus-4-6`, `claude-opus-4-5-20251101`
- Sonnet: `claude-sonnet-5-6`, `claude-sonnet-5-5`, `claude-sonnet-5`, `claude-sonnet-4-6`
- Haiku: `claude-haiku-5-5`
- Fable: `claude-fable-5-2`, `claude-fable-5-1`, `claude-fable-5`
- Mythos: `claude-mythos-5-2`, `claude-mythos-5-1`, `claude-mythos-5`, `claude-mythos-preview`

**Reading the tables together.** `claude-opus-4-6` accepts effort, defaults to `high` and can go to `max`, yet it has no `xhigh`. `claude-sonnet-5-5` defaults to `high`, whereas `claude-sonnet-5-6` defaults to `medium`. Support for `max` does not imply support for `xhigh`, so a routing layer should track the two levels separately.